# How to Phrase a Request for `/write-query`

The `/write-query` command belongs to the Data Analyst plugin in Anthropic's anthropics/knowledge-work-plugins repository on GitHub. It turns a plain-language description into SQL tuned to your dialect and written to best practices. These steps combine what the skill looks for with its tips for users.

**1. Type the command, then the need.** The form is `/write-query <description of what data you need>`. One of the skill's own examples reads:

```
/write-query Count of orders by status for the last 30 days
```

**2. Cover what Claude is told to parse.** The skill directs Claude to read your description for six things: output columns, filters (time ranges, segments, statuses), aggregations (GROUP BY, counts, sums, averages), joins, ordering, and limits (a top-N or sample requirement). In the example, the count by status is an aggregation and the last 30 days is a filter.

**3. State your dialect upfront.** Doing so gets the right syntax immediately. When the dialect is not already known, Claude is instructed to ask you to choose among PostgreSQL (including Aurora, RDS, Supabase, Neon), Snowflake, BigQuery, Redshift, Databricks SQL, MySQL (including Aurora MySQL, PlanetScale), SQL Server, DuckDB, SQLite, or Other, which prompts a request for specifics. The answer is to be remembered for later queries in the same session.

**4. Include table names if you know them.** If you do not, Claude helps you find them.

**5. Say how the query will be used.** Specify whether it must be idempotent, meaning safe to re-run, or is one-time. For a recurring query, mention whether it should be parameterized for date ranges.